**Uploading first, referring second: how Rust code hands a file to Claude**

Anthropic's Rust SDK splits work with the Files API into two stages. The file is first stored through the Files API. A message then names the stored file by its ID.

Storage goes through the client that `client.files()` returns, which needs no beta header. That client has five methods: `upload`, `download`, `list`, `retrieve_metadata` and `delete`. The first stage uses `upload`, which accepts an `Upload` value (the SDK's description of the file to send) and yields a file object:

```rust
let file = client.files().upload(upload).await?;
```

The field that matters for the second stage is `file.id`. It is the handle that a content block, one piece of a message, uses to point at the stored file.

Blocks that point at a file are built with a constructor named `from_file_id`. Which type provides it depends on what was uploaded. A document such as a PDF calls for `DocumentBlockParam::from_file_id`, and an image calls for `ImageBlockParam::from_file_id`.

A user message can carry more than one block, so the file and the instruction about it travel together:

```rust
let question = MessageParam::user([
    DocumentBlockParam::from_file_id(&file.id).into(),
    ContentBlockParam::text("Summarize this report."),
]);
```

The two array elements are written differently. The document block ends in `.into()`, which converts it for use in the list of content blocks. The text block made by `ContentBlockParam::text(...)` is placed in the array without any conversion.